The progress indicator in a marathon travel planner shows "searching the web" and needs a signal to clear it. In one turn, Claude directly called web search and also the app's `get_registration` function, and the response arrived with no search outcome. The developer wants to know when that search actually happens.

Web search is a server tool, run internally rather than by the app, and a `server_tool_use` block without a result block marks an unfinished call. For a server tool Claude called directly, the Claude API runs it on the request that returns the client `tool_result` blocks, here the registration answer. That request needs a user message with nothing except those blocks, plus the same `tools` array. Added text would end the turn early and cause a 400 error naming the unresolved server tool.

The next response then starts with the server tool's result block, which is the cue to clear the indicator.